# Reading silence in an audit trail

An empty stretch in a log can mean that nothing happened or that the event is not logged. For Inference hooks, through which a Claude Enterprise organization has requests judged by its own AI security server, the Activity Feed logs four things: configuration changes, denials, circuit breaker trips, and requests that proceeded uninspected for lack of a verdict. Several real events fall outside that list.

The first gap depends on **Mode**. Uninspected requests are recorded only when **Enforce verdicts** is on and the mode is **Allow the request**. An organization using **Block the request** or **Shadow mode** gets no individual entry for a failed request.

A second gap opens when sustained server failures trip the circuit breaker. The trip yields one `inference_hooks_circuit_breaker_tripped` activity, however many requests are affected, and per-request Inference hooks activities cease until the breaker resets. That single entry stands for the whole window. The feed also says nothing if the breaker recovers automatically, in any mode.

The trip entry has its own precondition: the Compliance API must be enabled for the organization. A SIEM or other monitoring tool that ingests the feed can alert on the activity only when that holds. Administrators have a further signal, since trips also raise a notification in the claude.ai notification center.

File checks, which are in beta, add three more unrecorded outcomes. No entry is written when a file is refused for its size, when a file is refused without a verdict, or when a file goes ahead because Anthropic can't read whether the organization may use Inference hooks.